**First request when Claude is billed as Agent Platform usage**

Some teams want Claude charged by Google Cloud as Agent Platform usage, with Google Cloud managing the rate limits and no Anthropic organization involved. Such a team begins by installing an SDK, and once that is in place it makes its first request. This arrangement is called Claude Models on Google Cloud (Google managed), and the walkthrough for the install-then-request sequence is at https://platform.claude.com/docs/en/build-with-claude/claude-models-on-google-cloud/google-managed.